**`/status` and the `Profile` row**

`/status` in Claude Code shows which credential source was chosen among a named Anthropic profile, Workload Identity Federation variables, and the active profile. When one of these was picked, a `Profile` row names the source and appears in place of the `Login method` row. If the profile is the credential in use, the output also includes `Organization` and `Email` rows for the profile's account.